**Q: How does ib-check-deck rank what it finds? I need to know what stops a deck from going out.**

Findings fall into three severities, and the report follows the structure in `references/report-format.md`. In `ib-check-deck`, a skill in the Pitch Agent plugin of Anthropic's anthropics/financial-services repository, Critical covers number mismatches, factual errors and data that contradicts the narrative; these block client delivery. Important covers language problems, missing sources and terminology drift, which should be fixed. Minor covers font sizes, spacing and date formats, which the skill treats as polish. Only the Critical category is described as blocking delivery to the client.